**What is the token limit called in each Claude SDK?**

*We have a PHP service and a C# service. Both occasionally log `stop_reason: "max_tokens"` on structured outputs, once with empty output. Doesn't empty mean the limit wasn't the cause? And which setting do we change?*

Empty output fits this stop reason. A Claude structured outputs response that is cut off with `stop_reason: "max_tokens"` can stop before it reaches the limit, and what it returns might be short, empty, or incomplete and not match your schema. Don't parse it. Retry with a higher limit.

In PHP and Java the setting is `maxTokens`, in C# and Go it's `MaxTokens`, and otherwise it's `max_tokens`. Your PHP service raises `maxTokens`, and your C# service raises `MaxTokens`.